**Failure triage, flakiness and release readiness in Quality Supervisor: a comparison**

Three components of Quality Supervisor, a Claude marketplace plugin for Qase, are easy to confuse: `triaging-test-failures`, `analyzing-test-flakiness` and `assessing-release-readiness`. As the plugin's listing describes them, they differ in scope and in output.

| Component | Scope | What it delivers |
|---|---|---|
| `triaging-test-failures` | The failures in a Qase test run | Failures clustered by error signature, real product bugs set apart, and filed defects |
| `analyzing-test-flakiness` | A Qase project | The genuinely flaky tests, separated from broken ones |
| `assessing-release-readiness` | A release scope | An evidence-backed go / no-go assessment |

Triage starts from a test run. It groups the failures by their error signature, then separates real product bugs from three kinds of noise: automation, environment and flaky. It also files defects.

Flakiness analysis works at the level of the project and asks a narrower question. A flaky test here means a case that both passes and fails. The component finds those cases and distinguishes them from tests that are simply broken. Flakiness therefore appears in both components, as one category of noise in triage and as the main subject of `analyzing-test-flakiness`.

Release readiness addresses a decision. The user's release scope in Qase can be a milestone, a test plan or a set of runs, and the result is a go / no-go assessment supported by evidence. It is intended for moments when a user asks whether they are ready to ship, release or cut a version.